**When a dev server can't bind a port in the Claude Code sandbox**

A developer on a Mac who starts a local dev server under Claude Code's sandbox may find that the server can't bind its port. Claude Code 2.1.281 (September 23, 2026) improved the sandbox guidance for this case, so that Claude named the setting to look at. The change was guidance, and it was specific to macOS. The setting Claude pointed to was `sandbox.network.allowLocalBinding`.